**What happens if I leave out a field marked "required" in a Claude Desktop on 3P config object?**

The object or list entry that should hold the field is not valid without it. For example, `clientId` is required in `bootstrapOidc`, and `serverName` is required in each `orgPluginSettings` entry.

How Claude Desktop on third-party (3P) deployments reacts depends on the key. It does one of three things:

- drops that entry alone,
- treats the whole key as unset, or
- applies a restrictive value in its place.

Since the outcome varies, a missing field may cost you one list entry or the entire setting, or leave a restrictive value that you did not choose.